**Q: I'm at the bench most of the day and can't block out an afternoon for lectures. Could I realistically fit AI Fluency for Scientists into small gaps?**

Yes. Every lesson in Claude Academy's AI Fluency for Scientists (beta) course runs between 2 and 7 minutes, and most of them are hands-on exercises that you do in Claude. At a pace of one module each weekday, you reach the end in about eight weeks. The course itself suggests choosing 10 minutes that are usually quiet, such as with your first coffee or during an incubation.